Following a restart of the service that hands out agent work, a site reliability engineer notices that one leftover Sandbox was deleted while another was suspended and got a new Secret. Neither had a pod any more.

`cma-dispatcher` (anthropics/anthropic-cli) made both choices on its direct path (`-claim-mode direct`), where a pod proves its identity with a per-sandbox nonce that a restarted dispatcher no longer holds. Once the pod is gone, a Sandbox with no recorded handoff and no stored workspace claim is deleted, and the next handoff recreates it.

A Sandbox stored with a claim, or past the first collection of a work item, is kept and re-armed. The dispatcher suspends it if it is not already suspended, writes a fresh nonce Secret and points the fetch container at it. Any failed read while resolving such a Sandbox fails the handoff.